The beta Approve Spend Limit Increase Request endpoint of the Claude API can be called with curl. The ID of the pending request goes in the URL path, and the JSON body carries the new limit and its period:

```bash
curl https://api.anthropic.com/v1/organizations/spend_limit_increase_requests/$SPEND_LIMIT_INCREASE_REQUEST_ID/approve \
    -H 'Content-Type: application/json' \
    -H 'anthropic-version: 2026-10-21' \
    -H "Authorization: Bearer $ANTHROPIC_API_KEY" \
    -d '{
          "amount": "50000",
          "period": "monthly"
        }'
```

This call writes a monthly per-user spend limit of `"50000"` minor currency units for the requester and moves the request to `approved`. Anthropic emails the requester unless `suppress_notification` is set.